`client.files.download` retrieves the content of a Claude Files API file by ID in the Anthropic Python SDK, with one restriction on origin. The file must have been created by the code execution tool or by skills. Anything a user uploaded cannot be downloaded. In the example, the ID stands for a file that the code execution tool or a skill produced. SDK 0.124.0 or later is required, with no beta header.

```python
import anthropic

client = anthropic.Anthropic()

file_content = client.files.download("file_011CNha8iCJcU1wXNR6q4V8w")
file_content.write_to_file("output.txt")
```